`/firecrawl:search` and `/firecrawl:map` are slash commands provided by the Firecrawl plugin for Claude Code. The search command searches the web and returns scraped results. The map command works on a site and discovers all the URLs on it.

```
/firecrawl:search
/firecrawl:map
```